Being in beta does not make an administrative endpoint on Claude Platform Enterprise-only. The Claude Code Managed Settings API and the project tag endpoints are beta features limited to Claude Enterprise (claude.ai) organizations, but another beta set accepts calls from a Claude Console organization as well as from an Enterprise one. That shared set is the IP allowlist endpoints.